**Decision guide: Web Search or Research for career planning in the Claude app**

Claude offers two features for bringing outside information into a career plan, and the choice depends on how deep the question goes.

**Choose Web Search when the question is narrow.** Web Search lets Claude look up current information on the web. It fits quick, specific answers that ground your planning. Typical cases are:

- details about a company you are targeting
- recent events in the industry you want to enter
- programs that could help you build a missing skill

A student aiming for an Associate Product Manager role at a music streaming company might ask what has happened recently in that industry, add the answer to a plan, and move on to the next item.

**Choose Research when the question calls for in-depth analysis.** Research is the Claude feature for larger investigations, such as understanding your target roles and companies thoroughly. Without it, you would have to collect the pieces and fit them together yourself. Research does that assembly for you.

**A quick test:**

| What you need | Feature |
|---|---|
| One fact about a target company | Web Search |
| Names of skill-building programs to consider | Web Search |
| A deep analysis of roles and employers, assembled for you | Research |

Before relying on Web Search, make sure it is enabled. If you have the new Claude experience, no web search toggle exists, and Claude searches the web when doing so helps.